A grayed-out Apply button that tells a Claude Enterprise organization to contact Anthropic Support means the organization has no way to make the change by itself. When the button is available, the Primary Owner is the one person who can use it. The change is permanent, reaches the entire organization, and switches off some settings without bringing back their earlier values automatically. These conditions govern the unified HIPAA configuration, the setting that lets a Business Associate Agreement with Anthropic cover chat, Claude Code, Cowork (local mode), and several cloud features.